**When the Claude Cookbook RAG judge fails an answer**

The judge in the end-to-end evaluation of the July 2024 Claude Cookbook guide "Retrieval augmented generation" (Claude 3.5 Sonnet in the recorded run) marks a generated answer incorrect if it omits a critical element of the reference answer. A reasonable remainder does not rescue it. One answer about chain of thought prompting covered latency but missed the second key decision factor and was failed. Another discussed cost and speed in general terms where the reference named specific metrics, and it also received `is_correct` false.